Claude Haiku 4.5 accepts a thinking budget on every platform that offers one: the Claude API, Amazon Bedrock, Claude Platform on AWS, Claude Models on Google Cloud and Microsoft Foundry. The other models have narrower reach. Claude Mythos Preview takes `budget_tokens` on the Claude API only. Claude Opus 4.5, along with Claude Opus 4.6 and Claude Sonnet 4.6 (both marked deprecated for this feature), is absent from Microsoft Foundry (hosted on Azure), and on Bedrock appears only under bedrock-runtime. The Messages API feature with this uneven coverage is extended thinking.